"Build a campaign brief" is an example task for Claude Cowork, Anthropic's product for handing off work to Claude. The input is rough notes and the output is a formatted campaign brief. It follows the usual Cowork pattern: you brief Claude on the task, step away, and return to a result that is ready for your review.